A large connector-list time in Claude for Excel, PowerPoint, Word, or Outlook telemetry need not come from one slow request, because the add-in fetches the user's Claude account connectors up to 100 per page and the measured time can span multiple requests. A figure near zero is expected when no Claude sign-in token exists (`mcp.fetch_status` of `no_auth`), as nothing is requested. No figure appears when the status is `not_attempted`. In your OpenTelemetry collector, this millisecond measurement is the `mcp.fetch_duration_ms` attribute of the `agent.query` span.